**Design note: storing access changes from the Compliance API feed**

Our importer reads `GET /v1/compliance/activities` (Claude Compliance API) and keeps a history of two kinds of access change. Both activity types have optional fields, so the schema must tolerate their absence.

**Smart Reports scope.** `claude_insights_resource_access_updated` reports changes to the directory groups or attribute values on which a member may run Smart Reports (aggregate analyses of organization usage). We expand each activity into one row per item. Group rows come from the optional string arrays `added_scim_group_ids` and `removed_scim_group_ids`. Attribute rows pair a name with a value: entries in `added_scope_attribute_values` belong to `added_scope_attribute`, and entries in `removed_scope_attribute_values` belong to `removed_scope_attribute`. The name is a directory attribute such as "department" or "cost_center", and it is unset when no value was added or removed on that side. Added values are customer directory text, so we store them verbatim.

```python
def scope_rows(a):
    for side in ("added", "removed"):
        for g in a.get(f"{side}_scim_group_ids") or []:
            yield (a["account_id"], side, "group", g)
        attr = a.get(f"{side}_scope_attribute")
        for v in a.get(f"{side}_scope_attribute_values") or []:
            yield (a["account_id"], side, attr, v)
```

**Plugin site access.** `claude_plugin_listed_web_request_sites_accepted` is recorded when an admin accepts the new sites in a plugin version so Claude can reach them for the organization. One row per activity is enough. The columns for `marketplace_id`, `plugin_id`, `plugin_version_id` and `opened_site_count` (the number of sites this change opened) are non-null. The column for `previous_plugin_version_id` is nullable, because it holds the version whose sites the organization had accepted before, and the field is unset when there was none.